**`outputConfig(Class<T>)` and the supported JSON Schema subset**

The `outputConfig(Class<T>)` method of the Claude Java SDK takes a class and checks the schema derived from it. Structured outputs supports only a subset of the JSON Schema language, and the SDK generates schemas from classes automatically to align with that subset.

```java
MessageCreateParams.builder()
    .outputConfig(BookList.class)
```

`BookList` stands for your schema class. This check is local validation, done without sending a request. Remote validation is separate: the Claude API validates the JSON schema too when it receives the request.